**How Slack's AI handles long discussions**

Processing lengthy discussions and giving each user a personalized tone and format are two results that Anthropic's Slack case study lists for Slack's AI features. The case study traces both to a single technical advantage of the Claude models that Slack uses, without identifying a model version. That advantage is what it calls Claude's "Extensive Context Window."